**Our identity provider has a quirky token flow that `client_id`, `scope`, `params`, and `auth` can't express. Are we stuck on self-hosted Claude Managed Agents?**

No. Leave the `exchange` block out of your `oauth_exchange` credentials and move the token request into your own code:

```yaml
inference:
  credentials:
    supplier: oauth_exchange
    assertion:
      url: "https://app.example.com/assertion"
      auth: { type: bearer_file, token_file: /etc/callback/token }
```

Normally your HTTP callback returns a signed assertion, and the server exchanges it at your OAuth token endpoint. Without `exchange`, the callback gets the access token itself, by whatever flow your identity provider needs, and returns it in the `assertion` field of its reply. The server then sends that value to the model gateway. The field name stays `assertion` even though it now holds the access token.